A recruiter's one-page hiring summary looks cluttered: heavy lines cross every chart, the charts touch each other, and departments run from A to Z, which hides who hired most. The layout principles in the data-visualization skill of Anthropic's Data Analyst plugin (anthropics/knowledge-work-plugins) cover each complaint. "Chart junk" means gridlines, borders and backgrounds that carry no information, and the skill says to remove them. Charts should not be crammed together, because each needs white space around it. Categories should be sorted by value rather than alphabetically, unless they have a natural order such as months or stages. The recruiter's department chart gets sorted by hires, while her chart of interview stages keeps its sequence. The skill's bar pattern sorts and strips borders like this:

```python
df_sorted = df.sort_values('metric', ascending=True)
ax.spines['top'].set_visible(False)
ax.spines['right'].set_visible(False)
```